Months after a tuning round, a podcast show-notes generator on the Claude API gets a new maintainer. He sees that one speed change was kept and that its numbers look good, but two things are missing: how the figure was obtained, and whether anything was sacrificed for it.

Both belong in the last column of the options table, the per-lever record of a measured latency-optimization search, in which many candidate changes (levers) are compared on an eval. The Note column says which route measured the lever. When the lever is a trade, the Note also says what the trade gives up.

For the show-notes generator, a row for a setting that buys seconds with a higher cost per task would name the measuring route and state that added cost as the thing given up. A lever that is not a trade needs only the route.